Basic 21 CFR Part 11 compliance, together with regular audits and an established validation program, places an organization only at the middle level of readiness, worth 3–4 points. Reaching 5–6 points takes proactive controls, automated audit trails and AI outputs validated for submission, while an organization with reactive, manual controls and AI outputs that are not audit-ready earns 1–2. Anthropic defines these levels for the regulatory and compliance readiness dimension of its Life Sciences AI Adoption Index.